**Seeing when Office agents summarized a conversation**

When an Office agents conversation nears the context window limit, it is summarized automatically, and each summarization leaves one CLIENT span in the trace. Token counts from before and after are recorded as `compaction.pre_tokens` and `compaction.post_tokens`, with the difference in `compaction.tokens_saved`. A boolean, `compaction.success`, gives the outcome. The trigger value is currently always `reactive`, stored in `compaction.trigger`. This span is called `agent.compaction`. It is delivered to organizations with a custom OpenTelemetry collector, either on Claude Enterprise or through Bedrock, Vertex AI or a gateway.